A script that configures automated Claude access for an event-ticketing site ran from start to finish on the lead engineer's laptop. Before moving it into the nightly pipeline, he wonders whether it will behave identically there.

It may not, because the credential changes. The Workload Identity Federation (WIF) endpoints of the Claude Admin API take an OAuth bearer token with the `org:admin` scope, and there are two ways to get one, each with its own permissions.

On the laptop, the token came from his own interactive login with the `ant` CLI, so it acted as a user. In the pipeline, the token would come from a federation rule, which lets a workload exchange its identity token for an access token. That federated token acts as a service account, and it cannot perform every WIF Admin API operation. He should check each step of the script against the federated token's permissions before relying on the pipeline.